An IT administrator, Mei, hears from one engineer that remote Claude Code jobs can be left alone for weeks, while another says that his stop overnight. She looks through the app for something showing who is right and finds nothing.

Both reports can be accurate. In a Claude Desktop SSH session, Claude Code runs on a remote machine, and with a Claude account, Desktop signs it in there. A task waits or stops once that sign-in expires. Some plans and organizations get a sign-in lasting up to 30 days. For a user who qualifies, it arrives at the next sign-in to Desktop with an SSH connection saved.

Claude Desktop doesn't display whether a user has the longer sign-in. Mei should tell her engineers not to count on it, and to let Desktop renew the sign-in before or during a long task.